**The iOS Simulator pane in Claude Code project threads**

The iOS Simulator pane lets a Claude Code project thread run your app in the simulator. It's available to threads that run on your own computer through Remote Control, the feature that makes a thread a Claude Code session in a local folder. There is one setup condition: to use the pane, turn on Remote Control from the Claude desktop app on a Mac. Projects themselves are in public beta on Pro, Max, Ultra, Team, and Enterprise plans.